**Four reasons to update an AI policy before its yearly review**

A nonprofit brings in a new AI tool, someone violates the policy, a regulation changes, or guidance from the sector calls for a revision. In any of these four situations, an AI usage policy drafted with Claude should be updated without waiting for its scheduled annual review. Claude Academy, in the use case "Generate an AI policy", calls these conditions policy review triggers and advises building them into the document in addition to the yearly schedule, because the AI landscape changes rapidly.